**When I archive a Managed Agents thread on Bedrock, can I see what it consumed, like tokens, caching and web searches?**

Yes, in the `usage` object of the returned thread, which is cumulative for the thread and null until it first runs. Anthropic's example response for the beta Archive Session Thread endpoint on Amazon Bedrock shows this shape:

```json
"usage": {
  "active_seconds": 0,
  "cache_creation": {
    "ephemeral_1h_input_tokens": 0,
    "ephemeral_5m_input_tokens": 0
  },
  "cache_read_input_tokens": 0,
  "input_tokens": 0,
  "list_cost": {
    "amount": "2500",
    "currency": "USD"
  },
  "output_tokens": 0,
  "server_tool_use": {
    "web_fetch_requests": 0,
    "web_search_requests": 3
  }
}
```

Input, output and cache-read tokens are top-level counts, cache creation is split into 5-minute and 1-hour fields, and `server_tool_use` counts web search and web fetch requests. Note that `list_cost.amount` is a string.